**`provider_config.gcp.region`**

`provider_config.gcp.region` is the Google Cloud region of the bucket behind an `anthropic_beta_external_storage` resource in the Anthropic Terraform provider. It is an optional string, and `us-east5` is one example value. The region must be one of the single regions that the setup guide lists. Dual-regions and multi-regions aren't supported.

```terraform
gcp = {
  region = "us-east5"
}
```